**Q: I'm new to this and just want Claude to show me how my pages did on Bing each day, and maybe send Bing my sitemap. Which part of the Bing Webmaster Tools by Markifact plugin is meant for that?**

A: The component named `bing-webmaster` is the one for both jobs. The plugin's Claude marketplace listing describes it as working in Bing Webmaster Tools through Markifact. It is meant for Bing search performance by query, page or day, which covers a daily view of how pages did, and for URL and sitemap submission. The listing also names crawl stats, Bing keyword research, and blocking or unblocking URLs among its uses. Submitting a sitemap is a change, and the listing says every change waits for your approval.